**Where to find official billing for Claude Code usage**

Official billing figures for Claude Code depend on how it is accessed: GCP Billing serves Google Cloud users, AWS Cost Explorer serves AWS users, and the Anthropic Console serves users of the Anthropic API. These are the places to look when cost metrics differ from the expected values, because those metrics are only approximate. The advice is stated in `troubleshooting.md` of Anthropic's GitHub repository `anthropics/claude-code-monitoring-guide`.